**Why fetching can be off in a Claude Desktop on 3P chat**

When web fetch is disabled in Chat in Claude Desktop on third-party (3P), a missing allowlist is one possible cause. The app makes fetches itself, on the device and outside any sandbox, and it tests every one against the hosts allowed in `allowedEgressHosts`. Without that setting, nothing is fetched this way. An organization that sends Web Fetch through an MCP server of its own is the exception, because the server does the fetching and `allowedEgressHosts` has no say over it.